**Worked example: the Meeting Calendar in the Claude Agent SDK email agent demo (TypeScript)**

This example follows the undated UI state proposal for the email agent demo, whose implementation checklist is entirely unchecked.

The state is declared in `meeting-calendar.ts` as a `UIStateTemplate`, the interface with `id`, `name`, optional `description` and a typed `initialState`:

```typescript
export const config: UIStateTemplate<MeetingCalendarState> = {
  id: "meeting_calendar",
  name: "Meeting Calendar",
  description: "Tracks events and meetings",
  initialState: { events: [] }
};
```

Three components display it: `calendar-week-view.tsx`, `upcoming-events-list.tsx` and `event-timeline.tsx`. The actions `accept-meeting.ts`, `decline-meeting.ts` and `propose-new-time.ts` respond to invites, and `calendar-invite-listener.ts` parses them.

A listener works through `ListenerContext`. The proposal adds one member to it, `uiState`, and keeps the rest: `archiveEmail`, `starEmail`, `unstarEmail`, `markAsRead` and `markAsUnread` (each taking `emailId`), `addLabel` and `removeLabel` (taking `emailId` and `label`), `callAgent` and `notify`. An illustrative helper stores updated calendar data and labels the invite:

```typescript
async function saveInvite(
  context: ListenerContext,
  emailId: string,
  update: (state: MeetingCalendarState) => MeetingCalendarState
): Promise<ListenerResult> {
  const current = await context.uiState.get<MeetingCalendarState>("meeting_calendar");
  await context.uiState.set("meeting_calendar", update(current ?? config.initialState));
  await context.addLabel(emailId, "meeting");
  return { executed: true, reason: "Calendar invite saved" };
}
```

The fallback is there because `get<T>` returns `Promise<T | null>`. The write, `set<T>`, returns `Promise<void>`, and the same `uiState` object appears on `ActionContext` and `ComponentContext`.

`ListenerResult` requires `executed` and `reason`. It may also carry `actions?: string[]` and the new `components?: ComponentInstance[]`, which lets a listener hand back component instances as an action can.